**Q: A friend at another company joined the Development Partner Program with a button in Claude Console. We pay Anthropic by invoice and I don't have that button. Does that mean we're shut out?**

Not necessarily. Organizations on invoice billing don't see the option to join the Development Partner Program in their settings, so the missing button is expected. The self-service "Join" flow under Settings > Privacy controls in Claude Console is for accounts on prepaid billing. To find out whether your organization is eligible for this voluntary program, in which organizations share Claude Code sessions to help Anthropic improve its services and train models, contact your Anthropic account executive. One firm exclusion applies: accounts on Anthropic's zero data retention agreement are not eligible.